Amara, a freelance writer, linked Claude to her project tracker weeks ago. Today she is drafting a personal essay and wants the tracker out of the conversation, but she doesn't want to delete the link and set it up again later.

Each connector, the link between Claude and an outside service, can be switched on or off from a conversation. Amara clicks the **+** button in the chat interface, finds the tracker under **Connectors** or **Plugins**, and turns its toggle off.

The change reaches beyond this one chat. Outside a project, turning a connector off also turns it off in her new chats until she turns it back on. If the tracker seems missing when she starts a work chat tomorrow, she clicks **+**, finds the connector in the same place, and turns its toggle on.